**Readable session names in telemetry dashboards**

An observability engineer collects OpenTelemetry data from her company's third-party (3P) deployment of Claude Desktop. Her dashboards list sessions by ID alone, and team leads can't tell which row was which piece of work.

Claude Desktop v1.44121.1 (2026-09-02) added conversation titles to the OpenTelemetry export for 3P deployments. A `desktop_session_title_set` event carries each Cowork and Code session's title plus the Claude Code session ID, which she can join on to label her other data.

Two settings control what arrives. The event is sent when `otlpDesktopLogLevel` is `info` or lower. The title text is included only when `otlpContentCapture` includes `userPrompts`. If events show up without titles, she checks the second setting; if no events show up, she checks the log level.